**I'm new to this and not very technical. How do I get Claude onto my Windows laptop, and is it different on my partner's Mac?**

The app you want is Claude Desktop, and the steps are nearly identical on both computers. It needs Windows 10 or higher, or macOS 13 (Ventura) or higher.

1. Download the version for your operating system. Find Windows for your laptop, or macOS for the Mac, and click "Download."
2. When the download finishes, open the file to complete installation.
3. Launch Claude from the Start menu on Windows or from the Applications folder on Mac.
4. Sign in with your account to get started.